A software architect is designing a product that needs several different models for different jobs, and she is unsure how to make them work together. She wants to see a shipped product where one model directs the others.

Genspark did this, according to Anthropic's November 2025 article "Building AI agents for startups." It built a multi-agent task automation system using Claude as the master coordinator for eight specialized AI models. Anthropic reported that Genspark reached $36M ARR (annual recurring revenue) within 45 days of launching its Super Agent platform, and that its AI-powered search engine served over five million users with dynamic workflows that adapt to query complexity. Its AI slides feature compressed five minutes of automated research work into results equivalent to three hours of manual effort.